# Design Note: State for a Workflow Run Dashboard in Claude Managed Agents

The dashboard shows dynamic workflow runs, the multi-thread jobs that an agent starts inside a Claude Managed Agents multiagent session (beta). It reads the primary thread's event stream, because run events have no webhooks.

**Keying.** Records are keyed on `workflow_run_id`, a field on every one of the seven event types: `workflow_run.created`, `workflow_run.status_running`, `workflow_run.status_idle`, `workflow_run.status_ended`, `workflow_run.error`, `workflow_run.phase_started` and `workflow_run.phase_ended`.

**Initial state.** A new record is shown as "created", not "running". Execution can begin well after creation, and only `workflow_run.status_running` signals it. The state machine also permits a move from created directly to idle, since a run idle from the start might send `workflow_run.status_idle` first.

**Paused state.** The label reads "paused" with no explanation, because the idle event never states a cause. Reaching the session budget is one example of a cause.

**Repeated transitions.** Running is not a one-time state. Every resume after a budget pause sends `workflow_run.status_running` again. Interrupts are the weak spot: the pause after one might send no idle event and the resume might send no running event, so the running and paused labels are treated as best available information.

**Phase timing.** Each `workflow_run.phase_ended` carries the run id, `workflow_run_phase_id` and `phase_started_id`. The dashboard closes a phase by matching `phase_started_id` to its start, never by position. Phases run one at a time today, but the API makes no such promise, so a record can hold several open phases.